A team of backend developers books its meeting through Claude Code, using an MCP server whose tools find and reserve rooms. The request is almost always the same: a room for eight at 9:00 a.m., falling back to 10:00 and then 11:00. Last month Tomás retyped it from memory and forgot the fallback times.

This is the kind of message an MCP prompt suits. A prompt is a message saved on an MCP server, and it fits requests that people send Claude repeatedly with only small parts changing, here the date. Once the team saves the request as a prompt, nobody retypes the steps, so nobody drops one. Tomás picks the prompt from Claude Code's list of commands and types the date, and Claude receives the whole message with that date filled in.